**Prerequisites for C# code intelligence in Claude Code**

.NET SDK 6.0 or later is one requirement, and a working install of the csharp-ls language server is another. The server can be added as a global .NET tool with `dotnet tool install --global csharp-ls`, or alternatively with `brew install csharp-ls`. Both requirements apply, on top of installing the plugin itself, to anyone using the C# LSP plugin (`csharp-lsp`) from the Claude plugin marketplace in Claude Code.